Uninstalling the Claude app in Slack or deleting a Slack channel leaves no entry in an organization's audit log, because Claude Tag deletions that start in Slack aren't recorded there. The same gap applies when a member selects **Disconnect** in the **Home** tab, and when the **Retention period for Claude Tag sessions** setting deletes sessions. Entries do exist for removing a channel's scope and for disconnecting a workspace or Enterprise Grid, and the Compliance API is how that audit log is read.